A user of the Claude for Manufacturing plugin gets the short answer in chat even when a skill has also built an HTML page. The two have different jobs, with the brief answer living in the conversation and the complete picture living on the page. The plugin's artifact style guide, `shared/artifact-style.md`, makes this a rule by treating the artifact as an addition to the chat reply and never as a substitute for it.